A developer's research assistant, built on the Claude API with the web_search and web_fetch tools, has stopped citing a trade site it relied on. His code is unchanged, so he wants to rule out an organization-level edit. The Compliance API logs such edits at `GET /v1/compliance/activities`. Within a `ClaudeOrganizationSettingsUpdated` activity, an `updates` entry of type `web_search_api_settings` records a change to the web search API setting. Its `current_value`, an optional object or null, has this shape:

```json
{
  "is_enabled": true,
  "domain_filters": {
    "allowed_domains": null,
    "blocked_domains": ["example.com"]
  }
}
```

The boolean `is_enabled` sits beside `domain_filters`, which may itself be null. Both `allowed_domains` and `blocked_domains` are optional arrays of strings or null. These filters are shared by the web_search and web_fetch tools, so they matter to both tools he uses. The entry's `previous_value` gives the setting immediately before the change.